**Q: I'm new to the Claude API in C#. I added `using Anthropic;` and the client resolves, but the compiler can't find `TextBlock` or `ToolUseBlock`. What did I miss?**

You need a second namespace. In Anthropic's official C# SDK, the non-beta request and response types are in `Anthropic.Models.Messages`:

```csharp
using Anthropic;
using Anthropic.Models.Messages;
```

That namespace holds `MessageCreateParams`, `Model`, `UserMessageParam`, `AssistantMessageParam`, `ContentBlock`, `TextBlock`, `ToolUseBlock`, `ToolResultBlockParam` and `Speed`. It also contains the tool definition classes, whose names begin with `Tool` (written `Tool*`). These are the types that go with calls on `client.Messages.*`, the non-beta path on an `AnthropicClient`. The root `Anthropic` namespace is where `AnthropicClient` and the top-level options come from, which explains why the client compiled already.